On her first day with the codebase, a systems programmer wants to find where a failed request gets retried and where the network call is finally made.

The CLAUDE.md guide of the Anthropic SDK for Rust (repository anthropic-sdk-rust) maps four folders:

- `src/resources/` has a handle per resource, with its methods.
- `src/types/` mirrors it, with each method's params and the models.
- `src/dispatch/` is the one request loop, covering headers, retries, deadlines, redirects and error mapping. Every method goes through it.
- `src/transport/` is the seam to the HTTP client and the timer.

Retries are therefore in `src/dispatch/`, and the boundary with the network is in `src/transport/`. One constraint matters when she edits: the crate builds without reqwest and tokio, so nothing outside the `reqwest` and `rt-tokio` features names them.